**Unassigned usage: its two origins**

Unassigned usage, in Claude Platform's Usage and Cost Analytics API (beta, header `analytics-usage-cost-2026-08-24`), had no project assigned when it occurred. It can come from before a session was added to a project. It can also come from some sessions, such as a Cowork session started on claude.ai or a chat in Chat and Cowork unified, which brings Cowork's features into claude.ai chat. Reports keep it in the rows with no project, unless it's from before December 15, 2026 (UTC).